Preparing a demand letter in Anthropic's `litigation-legal` plugin (claude-for-legal repository) takes two steps. Context comes first: the parties, the facts, the leverage and the privilege filters are collected adaptively by `demand-intake`. Writing comes second and begins only after an FRE 408 / privilege gate has run. The result is a `.docx` draft for a lawyer to review, carrying `[CITE:___]` placeholders for authority that counsel fills or confirms, along with a post-send checklist and an offer of matter creation. The skill responsible for that second step is `demand-draft`.